Sign in with Apple isn't available in Claude Duet for Mac. A person who created their Claude account with Apple signs in by email instead, using the address shown in their Claude account settings. Email is also the fallback in a second case: when Google blocks sign-in with a work account, the user signs in to the Mac app with their email address.